**Q: My understanding is that `search_result` blocks only work at the top of a user message. My Go app looks up documents through a tool, so am I out of luck?**

No, that understanding is too narrow. The Claude API accepts `search_result` blocks, which hold text you retrieved yourself so Claude can cite it, in two places: in a user message or inside a tool result.

The user message placement fits an application that retrieves first and sends the passages together with the question. The tool result placement fits your design, where the lookup happens as a tool and its output is returned to Claude. Put the retrieved passages in `search_result` blocks inside that tool result. With the Anthropic Go SDK, cited text then comes back on each response `TextBlock`'s `Citations` field.